"Can we get two more months to cover registration season?" the director of a summer camp network asks. Her enrollment chatbot runs on the Claude API, and the arrangement that puts its requests ahead of other traffic is nearing its end. The developer checks what terms exist.

The arrangement is a Priority Tier commitment, a set amount of input and output tokens per minute on a specific model version. Existing commitments have one of four durations: 1, 3, 6, or 12 months. Two months is not among them, and a fresh commitment of any length is unavailable, because service tiers are legacy and Priority Tier capacity is no longer sold. The camp network can continue using Priority Tier through its contract end date. If it needs guaranteed capacity for registration season, the step to take is contacting Anthropic sales at https://claude.com/contact-sales.